**Half our team runs the worker on Macs, half on Linux, and one person has a custom worker on Google Cloud. Is there one check we can all use to see that tools execute locally?**

Yes. Send the Claude Managed Agents (beta) session this task: `Write the output of "uname -a" to hello.txt in your working directory.` Then read the file on the worker host. If it describes that host's kernel, the self-hosted sandbox ran the tool calls there.

Only the location differs. For an `ant` worker started with `--workdir /workspace` on Linux or `--workdir ~/workspace` on macOS:

```bash
cat /workspace/hello.txt    # Linux
cat ~/workspace/hello.txt   # macOS
```

Your teammate on Claude Models on Google Cloud (Anthropic managed) should look for `hello.txt` in the working directory of the worker they wrote.